The Explanatory Output Style plugin for Claude Code asks Claude for insights, which are brief educational explanations given before and after writing code. Its README lists four things that these insights focus on:

- Specific implementation choices for the user's codebase
- Patterns and conventions in the user's code
- Trade-offs and design decisions
- Codebase-specific details rather than general programming concepts